The `name` test is the rule of thumb for choosing between updating and creating an agent in Claude Managed Agents. If the revised agent would carry the same `name`, it is conceptually the same agent with tweaked behavior, such as a better prompt or an extra tool, and `POST /v1/agents/{id}` should update it. A different persona or purpose calls for a new agent instead, created with `POST /v1/agents`.